A travel agency's itinerary builder keeps its Claude settings in a config file, and the validator insists that every version value be eight digits. It accepts the entry for the ready-made slide helper and rejects the one for the agency's own uploaded folder.

The validator assumes one format where Agent Skills have two. Skills managed by Anthropic use date-format versions such as `20251013`. Custom Skills, the ones uploaded to a workspace, get auto-generated IDs such as `skver_01AbCdEfGhIjKlMnOpQrStUv`. In Python, the `container` value for a Messages API request can hold both kinds:

```python
container = {
    "skills": [
        {"type": "anthropic", "skill_id": "pptx", "version": "20251013"},
        {
            "type": "custom",
            "skill_id": "skill_01AbCdEfGhIjKlMnOpQrStUv",
            "version": "skver_01AbCdEfGhIjKlMnOpQrStUv",
        },
    ]
}
```

The check should branch on `type` and also allow `"latest"`. A version is always a string, so it needs quotes in JSON or YAML even when it looks numeric.